**"Enforce the rules that can't have exceptions" in Claude Code**

Enforcing the rules that can't have exceptions means moving a rule out of written instructions and into configuration that Claude Code itself applies, such as a hook, a deny rule or a managed setting. The practice fits two failures: Claude did something that must never happen in the repo, or Claude skipped a step that must always happen. A prompt alone can't guarantee either kind of rule.